Marta keeps a recipe-costing plugin for restaurant kitchens in a repository that also holds her website. She points the Claude plugin directory's submission form at the top of the repository, selects **Validate**, and the report shows a blocking finding titled **No plugin.json**.

The developer portal at claude.ai/directory/manage needs the plugin folder, meaning the folder that contains the plugin's manifest at `.claude-plugin/plugin.json`. That folder can be the repository root or any subfolder. Marta's manifest sits here:

```
plugins/recipe-costing/.claude-plugin/plugin.json
```

Her plugin folder is therefore `plugins/recipe-costing`, not the root. A folder without the manifest blocks submission until the problem is fixed and validation runs again. She submits `plugins/recipe-costing` on the form's **Source** step, validates once more, and continues when the report has no blocking findings.